`period_to_date_spend` is a field of the Claude Enterprise Spend Limits API that reports how much a member has spent since the current `period` (the recurring enforcement window) began. Its value is a string in minor units of the billing currency, cents for USD, and it might include a fractional part, as in `"41280.125"`. If the spend reading is temporarily unavailable, the field might read `"0"`. Treat it as informational, not transactional.